Marguerite runs IT for a small research lab and would rather not hand out API keys. She wants each researcher to log in through a browser instead.

In Claude Desktop on third-party (3P), **Sign in with Claude Console** fits this: it applies when the inference provider is the Claude API and no static key or credential helper is configured. It opens the Claude Console sign-in and approval pages in the user's default browser. Marguerite's perimeter firewall must allow `platform.claude.com`, `hcaptcha.com`, `*.hcaptcha.com`, and `challenges.cloudflare.com`. If her researchers sign in to Claude Console with single sign-on, she also allows `api.workos.com`, `auth.workos.com`, and `sso.claude.com`.

She should add these hosts even when the **Egress** list in the in-app configuration window doesn't show them. The Claude API provider separately uses `api.anthropic.com` for inference and for the token exchange of browser sign-in.